**`"drop_block"` leaves the edit in place**

`prefix_mismatch_behavior: "drop_block"` (Claude API, beta `thinking-binding-controls-2026-08-01`) discards `thinking` blocks whose preceding history changed, so the request succeeds. The underlying edit remains unfixed, and several costs follow. Claude can spend extra output tokens working out reasoning it can no longer read, and this recurs on every turn if something changes on every turn. The prompt cache is invalidated from the first dropped block onward. Output quality and latency can also be affected.